**Q: The Go compiler rejects `anthropic.String("Priya")` as my vault's display name. What types does vault creation expect, and can I record my app's customer ID on it?**

For a vault in Claude Managed Agents (the container that holds MCP server credentials), `DisplayName` in `anthropic.BetaVaultNewParams` is a plain Go string, so drop the wrapper. Your own identifier goes in `Metadata`, which is a `map[string]string`:

```go
vault, err := client.Beta.Vaults.New(ctx, anthropic.BetaVaultNewParams{
    DisplayName: "Priya",
    Metadata:    map[string]string{"external_user_id": "usr_9f2k71"},
})
if err != nil {
    panic(err)
}
```

Both keys and values in that map are strings, so a numeric customer ID has to be converted to a string first. The method is `client.Beta.Vaults.New`, in the SDK's beta namespace, and the returned `vault.ID` is what later credential and session calls refer to.